Repeatedly running into limits in Claude for Government can be addressed with a larger allowance package, known as a seat tier. Moving to one does not clear past consumption: whatever has built up in each usage window carries over and is then measured against the new allowance size. Resetting a user's usage limits is a further option on a self-managed seat tier. The person able to take either step is the organization owner.